**Q: My understanding is that our Claude org's GitHub plugin marketplace only picks up changes when we bump a plugin's version. Is that right? And do pushes to feature branches count?**

A version bump isn't needed. For an organization plugin marketplace synced from GitHub on a Claude Team or Enterprise plan, automatic sync fires whenever a pull request is merged into the repository's default branch, whether or not the plugin version changed. Pushes to other branches, feature branches included, don't trigger anything. Pushing directly to the default branch does trigger a sync, but only after the repository's webhook has been set up. To check, look at the marketplace: if it still offers "Configure webhook," the webhook isn't in place yet. All of this assumes "Sync automatically" is on.